`Read` permission rules in Claude Code apply to the `Grep` and `Glob` tools only best-effort. A path-scoped `Read` grant therefore should not be relied on to keep searches inside a directory. The Claude Cookbook scheduled repository reviewer, built on the Python Claude Agent SDK, registers its own PreToolUse hook, `deny_reads_outside_repo`, which denies paths outside the repository so confinement holds without depending on that coverage.

```python
hooks={
    "PreToolUse": [
        HookMatcher(matcher="Read|Grep|Glob", hooks=[deny_reads_outside_repo(repo)])
    ]
},
```